**Could adding one redirect URI for our connector really disrupt Claude sign-in for existing users?**

It can if the OAuth app is live. A new redirect URI on a live app can start a review, and that review can limit sign-in to test users. Check the app's registered URIs first: sign-up from a connector needs one that points to your authorization server, and if a registered URI already does, you add nothing. Otherwise, add the URI on the app's **Settings** tab in the Claude Console and click **Save changes**, after reading the guidance on changing a live app. Signing in with Claude is a Beta Service, and its behavior can change.